Before recommending a biology tool to his department, a university librarian wants to know what data the underlying model learned from and how broad that data is.

For the EDEN by Basecamp Research connector in the Claude marketplace, the training data is a dataset named BaseData. Basecamp Research describes EDEN as its frontier biological foundation model and says it was trained on BaseData, which the company calls the world's largest biological dataset. By Basecamp Research's account, BaseData holds over 10 billion novel genes from more than a million species. The material was collected across 200+ sampling expeditions in 30+ countries.

The librarian's note should attribute these figures, and the "world's largest" description, to Basecamp Research.